**Allowed plugin MCP servers** is a field on the **Connectors** page of the Enterprise Admin Console, under **Organization settings > Desktop 3P**. Claude Code follows it while a developer is signed in to the organization. If the field is filled in, Claude Code ignores the MCP (Model Context Protocol) servers that developers or their projects set up themselves. A value saved earlier for Claude Desktop has this effect in the terminal too.